**How do I put a service account into one of my workspaces through the Claude API?**

Use the Create Service Account Workspace Member endpoint, which belongs to the beta organization endpoints of the Claude API. Send a `POST` to `/v1/organizations/workspaces/{workspace_id}/service_accounts`, naming the service account and the `workspace_role` that it should hold there. The call makes the service account a member of that workspace with the role you chose.

Check your credentials first. This endpoint needs an OAuth access token that carries the `org:admin` scope. An Admin API key is not accepted, so a script that authenticates with one has to switch to an `org:admin` OAuth token for this request.